An engineer at a language-tutoring startup has been asked to estimate the work of letting students log in with their Claude accounts. She needs a list of what the server has to do. With Sign in with Claude, which is in beta, the back end performs five steps on every click of the sign-in button:

1. Redirect the browser to Claude with a code challenge, the hash of a secret verifier used by Proof Key for Code Exchange (PKCE).
2. When the browser delivers the callback, check its `state` and `iss` values.
3. Send the returned code and the code verifier to `auth.claude.com`, which replies with an ID token.
4. Validate that ID token.
5. Create the student's account, or link an existing one.

Between steps 1 and 2, the student signs in to Claude and approves the app at `auth.claude.com`.